**Notion as the home of Brainlabs' skills library**

Brainlabs made Notion the home of its org-wide library of Claude Cowork skills, the custom extensions of Claude's capabilities that its employees write. Anthropic's case study explains that the media agency's knowledge base, meeting notes and team workflows already sat in Notion, so non-developers could author and use skills there directly. Notion packages each skill and pushes it to GitHub for revision. The Notion page remains the source of truth.